**First week as admin here. Where do I find the sign-in settings for the MCP servers we push to Claude Desktop?**

Open the Enterprise Admin Console by going to claude.ai → **Organization settings**, then open the **Connectors** page under **Desktop 3P**. Under **Managed MCP servers**, every remote entry has its own **OAuth** menu, and that menu controls how users sign in to the server.

The console isn't the only place where these settings exist. Claude Desktop's in-app configuration window has the same fields. If you deliver configuration by MDM or through a bootstrap configuration, the same settings are the `oauth` keys of the server's `managedMcpServers` entry.